**What fields go in a `managedProjects` entry for Claude Desktop on 3P?**

Each object in the `managedProjects` array, which defines ready-made projects for users, has four string attributes. `id` is required: you choose it, it must be unique in the list, and it uses lowercase letters, digits and hyphens. A new ID makes a new project. `name` is also required and appears in the user's list of projects. The optional `description` is a short text that users see with the project, and the optional `instructions` are for Claude in that project.

One entry could look like this:

```json
{
  "id": "sales-team",
  "name": "Sales team",
  "description": "Drafts and notes for the sales team",
  "instructions": "Keep drafts short and list open questions at the end."
}
```